Before recommending a Reddit add-on for Claude Desktop to her colleagues, a team lead named Ingrid wants an exact list of the operations it offers, so she can tell them what to expect from it.

The Claude marketplace listing for the Reddit MCP Buddy plugin names five tools:

```
browse_subreddit
search_reddit
get_post_details
user_analysis
reddit_explain
```

Ingrid can read these names beside the five key features in the same listing: browsing any subreddit, searching Reddit content across all communities, getting full post details including comments, analyzing user profiles with karma and post history, and understanding Reddit culture and terminology. A subreddit is one of Reddit's communities. Her note to the team can state that Reddit MCP Buddy has five tools: `browse_subreddit`, `search_reddit`, `get_post_details`, `user_analysis` and `reddit_explain`.